Customers of Lena's site-building service see a scrolling wall of events while Claude works, and she would rather show one panel that stays current. For a maintained display instead of an event log, a Claude Agent SDK application can use a `TaskTracker`, a class written in its own TypeScript or Python code. It watches assistant messages for `TaskCreate` and `TaskUpdate` `tool_use` blocks, stores tasks in a map keyed by task ID, and rerenders a progress summary on every change. Its state in TypeScript:

```typescript
type Task = { subject: string; activeForm?: string; status: string };

class TaskTracker {
  private tasks = new Map<string, Task>();
  private pendingCreates = new Map<string, { subject: string; activeForm?: string }>();
}
```

`pendingCreates` holds new tasks until their IDs arrive in tool results. With Claude Code v2.1.268 and later, models other than Claude Opus 4.7, Claude Sonnet 4.6, Claude Haiku 4.5 and earlier need an opt-in such as `CLAUDE_CODE_ENABLE_TODO_TOOLS=1` in `env`.